Latency-optimized Claude 3.5 Haiku is the faster version of the model that runs on AWS Trainium2 chips in Amazon Bedrock, released in public preview on December 3, 2024. Anthropic presented it as the ideal choice for use cases ranging from code completions to real-time content moderation and chatbots. It tied that recommendation to speed, saying latency optimization let Claude 3.5 Haiku deliver up to 60% faster inference.